An engineer wiring deal data into a research workflow asks what a well-known startup raised, gets nothing back, and sees no error. One cause named in the funding-digest skill of the S&P Global plugin is the `role` parameter of `get_rounds_of_funding_from_identifiers`, which the skill calls critical. The parameter sets whose side of a round is being asked about:

- `company_raising_funds` answers "What rounds did X raise?", the company perspective.
- `company_investing_in_round_of_funding` answers "What did investor Y invest in?", the investor perspective.

According to the skill, using the wrong role returns empty results silently. A question about the startup's own raises needs the first value, and a question about where an investor put its money needs the second.